A game studio's engineers use Claude Code with zero data retention (ZDR), and the studio has left artifacts turned off. One of its UI artists has a dozen menu prototypes on claude.ai/design and wonders how to keep them.

She has two routes. A project moved from standalone Claude Design to Claude becomes an artifact, so an organization with ZDR for Claude Code can move projects once an owner turns on artifacts. The owner should know that ZDR doesn't cover artifacts. If the studio decides to keep artifacts off, the artist needs to download her projects instead, and she must do so before the standalone version closes on December 14, 2026. Downloads don't include chats or comments, so anything she needs from those has to be saved separately.